The output template of the `research-start` skill, from the legal-clinic plugin in Anthropic's claude-for-legal repository, begins with a banner reading "RESEARCH ROADMAP — LEADS, NOT AUTHORITIES". Its first statement is "Nothing below is a verified citation." The banner tells the student to verify currency, applicability and accuracy and to find the actual cases. It adds that a wrong or outdated item is expected, since the roadmap is "a map of where to look, not a substitute for looking."